Priya, an engineering manager at a travel startup, wants to read and adjust the baseline Claude Code setup for her company's groups. She assumed that the baseline was a special group and spent time searching for its ID.

It is a separate sub-resource. The Anthropic Python SDK's beta organization API exposes the RBAC (role-based access control) group default for Claude Code managed settings as `rbac_group_default`. She reads it with `client.beta.organization.claude_code.managed_settings.rbac_group_default.retrieve()`, which sends GET /v1/organizations/claude_code/managed_settings/rbac_group_default. She changes it with `rbac_group_default.update(**params)`, a POST to the same path.

```python
def change_default(client, **params):
    default = client.beta.organization.claude_code.managed_settings.rbac_group_default
    current = default.retrieve()
    return current, default.update(**params)
```

Neither method accepts a group ID. Both return `BetaClaudeCodeRBACGroupDefaultManagedSettings`.